**Q: How big a payoff should I expect from auditing a prompt during a Claude migration? Give me a number.**

There are two measured numbers, and the spread between them is the lesson. One migration to a current Claude model had two arms. In the harder arm, with a heavily dated and extended prompt, the model upgrade alone barely moved accuracy, while auditing that same prompt recovered more than ten times the gap. In the milder arm, with only lightly planted cruft, the gap measured about 2×. The multiple scales with how dated the prompt is, so an old, sprawling prompt has more to recover than a mostly clean one. Treat both figures as a guide to shape and re-measure on your own eval.